**How to manage Claude Managed Agents environments with the Python SDK**

An environment in Claude Managed Agents (beta) is the reusable sandbox configuration that sessions reference by ID. It has no automatic end: it stays in place until you archive it or delete it. Four Python SDK calls cover day-to-day management, where `client` is your SDK client and `environment` is an object returned when the environment was created.

```python
# List environments
environments = client.beta.environments.list()

# Retrieve a specific environment
env = client.beta.environments.retrieve(environment.id)

# Archive an environment (read-only, no new sessions)
client.beta.environments.archive(environment.id)

# Delete an environment
client.beta.environments.delete(environment.id)
```

1. Call `list()` to see which environments exist.
2. Call `retrieve()` with an ID to look at a single one.
3. Call `archive()` to retire an environment. It becomes read-only, and new sessions can no longer be started with it.
4. Call `delete()` to remove it.

Two properties affect how many environments you need and how you track them. First, sharing is normal. Several sessions may point to one environment, and each of them still receives a sandbox instance of its own, with no filesystem state shared among them. You don't need an environment per session to keep their files apart.

Second, environments carry no versions. If you change one often, maintain your own log of the changes, so that you can later work out which configuration a given session ran with.

Before adding installs to a cloud environment, check what is already there. Cloud sandboxes ship with common language runtimes, databases and command-line tools preinstalled, and the Cloud sandbox reference has the full list.